**External Storage rule for transcripts and cases**

Copies of transcripts and cases have their own storage rule in an organization's Workspace Policy, applying to Workspaces that retain inference data. The rule covers whether External Storage is mandatory for those copies and which storage is permitted. After a policy change, the Claude Compliance API logs it in `GET /v1/compliance/activities` as null or as one of three objects: `RequiredSpecific`, `RequiredAny` or `Optional`. For organizations enabled for this member, the field to read on the `org_workspace_policy_updated` activity is `transcripts_storage`.